`Not among the sites that Claude allows this connector to show` is one wording of the developer console line that begins with `[mcp-ext-apps-host]` and names `frameDomains`. For the MCP App of a custom connector, meaning a connector that a user adds to Claude by URL, it has two possible meanings. Embedded sites may not be available for custom connectors where the view opened, or the connector may not count as custom. Embedded sites for custom connectors reach only a limited set of organizations, and not every conversation.